Caching in the Model Context Protocol (MCP), as defined in specification version 2026-07-28, is support for clients to store certain responses from an MCP server and reuse them, so that they re-fetch less often. It covers some results, not every result. Caching is complementary to MCP's change notifications, which are messages a server pushes when its data changes. The two mechanisms can coexist, so adopting caching does not mean giving up notifications.